# Migration guide: from automatic caching to an explicit breakpoint with the Claude Python SDK

Automatic caching in the Claude Messages API is switched on with a top-level `cache_control` field, and it places the cache breakpoint on the last cacheable block. A one-shot service, such as a ticket classifier that sends fixed rules plus a different ticket each time, fits this poorly. Its last block is the one that changes.

**Step 1: Gather static content at the front.** Tool definitions, system instructions, context and examples lead the prompt.

**Step 2: Find the boundary.** Pick the last block whose prefix is the same in every request that should share the cache. The incoming message, per-request context and any timestamp stay after it.

**Step 3: Move the marker.** Remove the top-level field and set `cache_control` on that block.

```python
import anthropic

client = anthropic.Anthropic()

def classify(rules, ticket):
    return client.messages.create(
        model="claude-opus-5-6",
        max_tokens=1024,
        system=[
            {
                "type": "text",
                "text": rules,
                "cache_control": {"type": "ephemeral"},
            }
        ],
        messages=[{"role": "user", "content": ticket}],
    )
```

After the first call writes the entry, subsequent calls read the cached rules. The default lifetime is 5 minutes, and Claude Opus 5.6 has a minimum cacheable prompt length of 512 tokens.

**Step 4: Decide whether one marker suffices.** A single breakpoint can stand alone, since automatic prefix checking finds the longest prefix already written by a prior request. Up to 4 are allowed. Add more when sections refresh on different schedules, such as rarely edited tools beside daily context, or when you want tighter control over what is cached.